While taking inventory of lab PCs, a technician named Leila found several machines with an older build of a research app. Its signing certificate had been replaced by a newer one, and she wondered whether Windows would call those builds badly signed once the old certificate expired.

Windows won't, in the case of the Claude Science desktop app. Versions through 0.1.60 were signed with the certificate whose SHA-1 thumbprint is `0D7581D2C51C59DF686C3000C70BF543F9F6C6CB`, and version 0.1.61 moved to a new one. Each signature carries a trusted timestamp, so Windows still treats versions signed with the earlier certificate as validly signed after that certificate expires. Leila should also record that the standalone app has closed. Access ended on December 16, 2026 (January 8, 2027 for Enterprise), and Claude Science is now in Claude.